**Structured outputs: no PHI in schemas**

Structured outputs in the Claude Messages API are HIPAA eligible, with one firm rule: protected health information (PHI) must not be included in JSON schema definitions. The schema is handled differently from the conversation. Prompts and Claude's outputs are not stored, whereas the JSON schema is cached for up to 24 hours since last use.